A monitoring alert fires for a grant-discovery tool used by nonprofits. The rule expects zero short-lived cache writes, because the team set every one of its caching markers to last one hour. The alert trips only on requests where Claude ran a web search.

Nothing is misconfigured. In a Claude API request with at least one `cache_control` marker, the API adds its own cache breakpoint on the results of server tools such as web search, web fetch or code execution. That automatic breakpoint always uses the default 5-minute TTL (time to live), whatever TTL the team's own markers carry.

These writes are reported in the response `usage` under `cache_creation.ephemeral_5m_input_tokens`. A nonzero value there is expected even when every `cache_control` the team set uses a 1-hour TTL, so the alert rule should allow for it on server-tool requests.